# Code review: `continue: true` in a multi-user TypeScript service

The change under review adds follow-up messages to a support tool built on the TypeScript Claude Agent SDK, where each user has a separate conversation.

```typescript
import { query } from "@anthropic-ai/claude-agent-sdk";

for await (const message of query({
  prompt: userMessage,
  options: {
    continue: true,
    allowedTools: ["Read", "Glob", "Grep"]
  }
})) {
  if (message.type === "result" && message.subtype === "success") {
    console.log(message.result);
  }
}
```

**Placement is right.** Continue, resume and fork are option fields on `query()`, given through `Options` in TypeScript (and `ClaudeAgentOptions` in Python), so the `options` object is the correct home for this setting.

**The choice of option is wrong (blocking).** Continue and resume both reopen an existing session, the stored conversation history, and add to it. They locate that session differently. Continue takes whichever session in the current directory is the most recent, which works well for an app running one conversation at a time. Here, if user A writes and then user B writes, a later message from A would be added to the most recent session rather than A's own. An app with several sessions has to use `resume`, and so does any app returning to a session that is not the newest.

**Requested change.** Capture the session ID from the `session_id` field on the result message, store it against the user, and pass it to `resume` on that user's next call. Tracking the ID becomes this service's job.

**On the planned "try another fix" button.** Resuming would append the second attempt to the user's existing history. Fork fits better: it starts a new session from a copy of the history and leaves the original as it was, so the user can still go back.